Elena spots a flag repeated across workflow files in anthropics/claude-code-action and suspects it is redundant, since she has heard that the action already behaves that way unprompted. She considers deleting it.

She is partly right. Claude Code Action starts sessions in auto permission mode by default, as implemented in `src/modes/permission-mode.ts`. The default does not apply with any of these:

- `allowed_non_write_users`
- `allowed_bots`
- a custom `ANTHROPIC_BASE_URL`
- `path_to_claude_code_executable`
- a `settings` input that sets a base URL or another mode, or is a file path

Even so, the flag stays. The repository's own workflows still pass `--permission-mode auto` for two reasons that its CLAUDE.md gives: the hardening check in `.github/workflows/workflow-hardening.yml` can see the flag, and a change to the default can't weaken those workflows. Elena leaves it in place.